**Distributing a Claude Code plugin as a package**

A plugin published to an npm registry, or available through a tarball link, can be listed in a Claude Code marketplace. Fetching goes through your npm client, and the contents are unpacked with no install scripts run, so the plugin cannot depend on such scripts executing. In the `marketplace.json` entry, this is the `npm` plugin source, configured with `package`, `version`, and `registry`.